**`/cost`, `/release-notes` and the cache-expiry hint in Claude Code 2.1.92**

`/cost` in Claude Code gained a per-model and cache-hit breakdown for subscription users in version 2.1.92. `/release-notes` became an interactive version picker in that release. Version 2.1.92 also added a footer hint for Pro users: when they come back to a session after the prompt cache has expired, the footer shows roughly how many tokens the next turn will send uncached.